Dana is a sales manager who keeps one browser tab open for her company's contract system and another for Claude. Several times a day she leaves a conversation with Claude to find an agreement, check it, and come back. She wonders whether the agreements could be reached from the place where she is already working.

Her company keeps its contracts in SpotDraft, and the Claude marketplace lists a plugin of that name. The SpotDraft plugin connects Claude to a user's SpotDraft workspace. Its listing describes the purpose in one line: "Search, review, and manage contracts from your SpotDraft workspace, right inside Claude." Those three activities cover what Dana leaves the conversation to do. To set it up, she goes to the SpotDraft listing at claude.com/marketplace/plugins/spotdraft and selects "Add to Claude", which opens in a new tab.